**Q: Multi-tenant Zoom app on Express. How do I cap requests separately for each customer?**

Key the limiter on the customer account. The Marketplace Publishing & ISV Guide in the partner-built Zoom plugin, found in Anthropic's knowledge-work-plugins GitHub repository, uses `express-rate-limit` with a `rate-limit-redis` store (prefix `rl:`) and applies it to `/api/`. The example allows 100 requests per one-minute window per customer. It identifies the customer by the `x-account-id` header and falls back to `req.ip` when the header is missing.

```javascript
const rateLimit = require('express-rate-limit');
const RedisStore = require('rate-limit-redis');

const apiLimiter = rateLimit({
  store: new RedisStore({
    client: redisClient,
    prefix: 'rl:'
  }),
  windowMs: 60 * 1000, // 1 minute
  max: 100, // 100 requests per minute per customer
  keyGenerator: (req) => {
    // Rate limit per customer account
    return req.headers['x-account-id'] || req.ip;
  }
});

app.use('/api/', apiLimiter);
```